**Permissions in Ironclad's MCP server search**

The search in Ironclad's MCP (Model Context Protocol) server, listed in the Claude marketplace as Ironclad Contracts, is an extension of Ironclad's contract search. Its results are automatically scoped to each user's permissions, so what Claude returns depends on what the person asking is permitted to see. Ironclad says the effect is that a team "spends less time searching and more time acting on what they find."